**A briefing that can be scanned in thirty seconds**

A morning briefing from Claude Cowork is most useful when it is quick to scan and short enough to get read. A steady layout takes care of the scanning: what's on fire, what's due, who's waiting, and the top three things to do. Staying under a page takes care of the reading. Both come from the prompt, through two techniques: naming the sections you want and setting a length limit.